For keys scoped to `read:plugins` or `write:plugins`, the Claude Enterprise Plugins API sets a fixed boundary: the organization where the key was created is the only one it reads or writes. The `organization_id` query parameter does not lift that limit. A read that uses it to name some other organization is answered with `404`, and the same response goes to any key that is unable to read linked organizations (Claude organizations grouped under one parent) when it names an organization other than its own.